**Briefing: the Langfuse Observability plugin for Claude Code**

Langfuse Observability is a plugin listed in the Claude marketplace at claude.com/marketplace/plugins/langfuse-observability. Its tagline on that page reads "The Langfuse x Claude Code Observability Plugin", which names the two products it joins: Claude Code, where the sessions run, and Langfuse, where the data about those sessions is sent.

The listing describes the plugin's work in two steps. First, it instruments Claude Code sessions, meaning that it adds tracing to them, and this tracing is OpenTelemetry-compatible. Second, it sends the resulting trace data to Langfuse. A trace here is a record of what happened during a session.

According to the listing, this arrangement enables visibility into four things:

1. Model calls, the requests made to a model during the session.
2. Token usage, the quantity of tokens consumed.
3. Latency, the time spent waiting for a response.
4. Agent execution flow, the sequence of steps that the agent carried out.

The marketplace page for Langfuse Observability also offers an install option and a "View source" link to the plugin source. When the page was recorded, it showed an install count of 575.